Shard keys, sort keys and indexes can be reviewed together in a summary of a SingleStore database schema. Claude Code users get that summary from one of the four slash commands in the official SingleStore plugin, which SingleStore made and which lists schema exploration among its features. The command that summarizes the schema is:

```
/singlestore-explore
```